The log file from a car-wash chain's scheduling script holds the model list but none of the request details the developer expected. The script turned on HTTP tracing and saved output with `>`, yet the trace scrolled past in the terminal and never reached the file.

The cause is the stream. The `ant` CLI, the command-line tool for the Claude API, writes its `--debug` trace to stderr, not standard output, and a plain `>` captures standard output only. Redirecting stderr saves the trace:

```bash
ant --debug models list > models.txt 2> trace.txt
```

Afterward `trace.txt` contains the exact HTTP request and response, headers and body, with API keys redacted. Any job runner or wrapper that records only standard output will miss the trace in the same way, so stderr is the stream to collect.